One activity timeline for every regional branch is the goal for a developer at a nonprofit federation. Each branch has its own Claude Enterprise organization, and all are linked organizations under one parent organization. He requests a new key with `read:compliance_activities`, but the timeline shows a single branch.

Where the key was created explains it. `read:compliance_activities` is a Compliance API scope that reads the Activity Feed. On a new Enterprise Admin API key, Compliance API scopes reach all linked organizations only if the key is created at admin.claude.com, and his was created elsewhere.

To cover every branch, he has the key created at admin.claude.com. The request goes to the primary owner, because an organization owner can select Compliance API scopes only on a key for their own organization. These scopes also work only while the Compliance API is on.